Reddit MCP Buddy, a Claude marketplace plugin that brings Reddit into Claude Desktop, makes two claims in its listing about speed and data. Under "Smart Caching," the listing promises "Fast responses with intelligent caching." Under "Clean Data," it states that the plugin returns "Only real Reddit data, no fake metrics."